**LetsFG's hotel price comparison**

LetsFG, a flight and hotel booking plugin in the Claude marketplace, reports the result of its own hotel price check. In what it calls its last check, it compared 15 well-known hotels in Paris and New York against a major booking site, using the same dates and the same guests, with taxes included. LetsFG says it was cheaper on all 15 hotels, typically by 20%. The figure is LetsFG's own claim, and the listing does not name the booking site.